**Is `--bg` only for launching a regular Claude session? I'd like to background a plain shell command, and sometimes one particular subagent.**

Claude Code's `--bg` flag (also `--background`) handles both cases when paired with a second flag.

Combine it with `--exec` to run a shell command as a background job instead of a Claude session. Combine it with `--agent` to run a specific subagent in the background:

```bash
claude --bg --agent my-custom-agent "investigate the flaky test"
```

Used with neither flag, `--bg` starts the session as a background agent and returns immediately. Its usual limits are worth remembering: it checks workspace trust for the directory before it starts, and it can't be combined with `-p` or `--print`.